Before approving a new tool for his team, an infrastructure manager at a university wants to trace the path of the data. His team scans its servers with Rapid7 InsightVM, and he asks three things about the add-on that a colleague proposed: where the records come from, where they end up, and how anyone looks at them afterwards.

The Claude marketplace listing for the Rapid7 Bulk Export plugin answers in three stages. First, the plugin connects to the Rapid7 Bulk Export API and fetches two kinds of records, vulnerability data and asset data. Second, it loads what it fetched into a DuckDB database, and that database is local. Third, it exposes SQL query tools, which are meant for AI-powered security analysis.

The manager can therefore write down a short chain: Rapid7's API supplies the data, a local DuckDB database holds it, and SQL tools query it.